Halfway through a booking chat, a concert venue's show sells out. The ticketing app must tell Claude to offer the waiting list from now on, and its current trick is to paste that instruction into the customer's next message as if the customer had typed it.

The Claude Messages API has a cleaner option. A message with `role: "system"` may appear in the middle of a conversation, inside the `messages` array, so the app's instruction is kept apart from the customer's words. In Python, the entry looks like this:

```python
{"role": "system", "content": "The show is now sold out. Offer the waiting list."}
```

No beta header is needed. Mid-conversation system messages work only on models that support them, so the developer confirms support for the app's model first. Such a message cannot open the array, because the first message must be `user`.